**Handover note for the next maintainer of our Claude Tag sync job**

You are inheriting the job that writes our Slack configuration through the Claude Tag API (beta, Claude Enterprise organizations only). We keep read-only mode on, which makes claude.ai and Slack refuse many manual changes. Here is what I learned about its limits.

*Our writes aren't permanent.* If the mode allows a manual change, that change can replace the value we set, because the later change wins. If someone turns the mode off, every setting and Bundle attachment is open to replacement.

*Settings differ in how well they hold.* On channels, group direct messages, workspaces, and the Slack defaults (Claude Tag's **Slack** page in claude.ai), `enabled` and `guest_policy` always refuse manual edits. `reply_mode` accepts them, so expect it to move. People can edit `instructions` and `model` only from Slack on a group direct message, and `environment_id` only to start or stop using a self-hosted runner pool.

*The channel list grows without us.* Nobody can set a channel up in claude.ai's administrative settings, yet a channel can appear after Claude's first use there, after someone saves an allowed setting on it, or after someone adds Claude in Slack. Adding Claude doesn't do this where Claude is off, apart from an exception for Slack Connect channels.

*It also shrinks.* Removing a channel from Claude Tag by hand is refused, except for a channel with a setting that stops the API from removing it. Deleting the channel in Slack is allowed and takes it out of Claude Tag too.

*The on-call Bundle moves freely.* Bundles give Claude access in channels. People can attach, detach, and delete the on-call one wherever it is attached. What they can't do is turn a normal Bundle into the on-call Bundle or turn it back.